**`/mcp` in a Claude Desktop SSH session**

`/mcp`, entered in Claude Desktop's prompt box, opens the **MCP servers** dialog. In an SSH session, this dialog is how you diagnose a server from `claude_desktop_config.json` that is missing from the session or doesn't start there. Select the server in the dialog and read its status line, which gives the reason. One possible status line is `Needs a browser sign-in on <host>.`